Skill 9 of the scientific-problem-selection skill, the Meta-Framework in the bio-research plugin of Anthropic's knowledge-work-plugins repository, suggests how many papers to track as a project moves through its stages. It recommends ~10-15 key papers from Skill 1 (Ideation), ~5-10 technical papers from Skill 2 (Risk), ~5-10 impact exemplars from Skill 3 (Impact), ~5 parameter lessons from Skill 4 (Parameters) and ~3-5 pivot examples from Skill 6 (Adversity). It gives the total as ~30-50 papers and calls that set the project's foundation.